**Isn't x-api-key where every Claude API credential goes?**

*I've been calling the Claude API for a long time and have always put my secret in `x-api-key`. I just started using the `ant` CLI, so I planned to drop the token from `ant auth login` into that same header in my curl scripts. Any reason not to?*

Yes: `x-api-key` is meant for API keys and nothing else. What `ant auth login` gives you is an access token, which is a different kind of credential and travels in a different header. Send it in `Authorization` as a bearer token:

```bash
-H "Authorization: Bearer $(ant auth print-credentials --access-token)"
```

Keep `x-api-key` for requests that you authenticate with an actual API key.